# Questions and answers: Claude Code agent view

Agent view is the Claude Code screen, opened with `claude agents` and currently in research preview, where you dispatch background sessions and attach to them to enter their full conversations.

**I attached and see `Session is starting`. What should I do?**
Wait. The supervisor, which is the process that runs background sessions, is restarting this session's process. For a session that should stay responsive, pin it in agent view using `Ctrl+T`.

**Why does my background session report `connect: no route to host` for a local-network host that my terminal reaches?**
On macOS 15 and later, a background session that hasn't been given Local Network permission can fail on a command that succeeds in the terminal. Click **Allow** if macOS asks for permission to find devices on local networks. Then tell the session to run the command once more.

**Can my sessions share what they discover?**
Yes. Cross-session messaging lets the sessions you run hand findings to one another. To coordinate multiple sessions that message each other, look at agent teams.

**I would rather not run the work on my own machine. What are my options?**
Claude Code in the cloud runs sessions in a managed cloud environment instead of locally.

**Can Claude track the parallel work for me?**
Projects does that. From one conversation, Claude coordinates parallel cloud sessions and tells you which ones need you. In agent view, by contrast, the sessions run on your machine and you dispatch each one.